**Q: Our company already has a spending commitment with Anthropic. Can any of it go toward third-party tools built on Claude, or only toward Anthropic's own products?**

It can go toward partner products through Claude Marketplace. Anthropic's Claude Platform page describes the offering in one sentence: "Use your existing Anthropic commitment to pay for Claude-powered solutions from our partners." The money comes from the commitment a customer already holds with Anthropic, and what it buys are solutions that are powered by Claude and offered by Anthropic's partners. So a company with an existing Anthropic commitment can apply it to a partner's Claude-powered solution through Claude Marketplace.